So that routine work does not begin on the most expensive option, a Claude Enterprise admin can choose which model a new conversation opens with. That choice reaches chat, Cowork, and Claude Code. Anthropic described this ability to set a default model in the July 1, 2026 Claude changelog entry that also introduced model entitlements, the beta controls over model and effort-level access.